**What `content` holds after a `max_tokens` or timeout stop**

`content` carries a Claude response's blocks. Under Resumable Messages (a Claude Platform beta, header `resumption-2026-10-08`), a stop at `max_tokens` or at the server timeout leaves only complete blocks in it. If one block finished and a second was interrupted, `content` has the first and not the second. If the stop arrived before any block was done, `content` is empty.